Working out "which decisions genuinely need a person" was the task CTO Fabio Rapposelli saw ahead as his company ran two pilots with Claude. One made fraud investigation, a workflow tied directly to financial loss, agent-led instead of human-in-every-step, keeping people involved where a decision warrants it. The other had Claude turn other teams' tickets into draft pull requests, leaving review and merge to engineers. Anthropic's case study describes both pilots at Satispay.